# Worked example: Claude Code on Amazon Bedrock from PowerShell

Dana has AWS credentials configured and connects to Amazon Bedrock directly, with no gateway or proxy. She has two goals: to try Mantle, the Amazon Bedrock endpoint that serves Claude in the native Anthropic API shape, and to find out whether auto mode checks are running in her sessions.

**Enabling Mantle.** In PowerShell she sets the Mantle switch and her region:

```powershell
$env:CLAUDE_CODE_USE_MANTLE = "1"
$env:AWS_REGION = "us-east-1"
```

A colleague on Bash or Zsh would run `export CLAUDE_CODE_USE_MANTLE=1` and `export AWS_REGION=us-east-1` for the same effect.

**Picking a model.** Her organization has been granted Claude Haiku 4.5 on Mantle, so she starts Claude Code with its Mantle ID:

```bash
claude --model anthropic.claude-haiku-4-5
```

She can also set the model from inside the session with `/model`.

**Testing the auto mode checks.** In auto mode, Claude Code by default asks Amazon Bedrock to check Claude's actions before they run. For a direct connection like Dana's, the test for the main conversation has two preconditions: Claude Code v2.1.319 or later, and a model that auto mode supports. After confirming both, and changing models if necessary, she proceeds in order:

1. She sends a prompt while in auto mode.
2. She waits until the reply arrives.
3. She runs `/status` and finds the **Auto mode server** row.

If that row shows `Enabled`, the checks are running for the main conversation. Had she connected through a gateway or proxy, this test would not be the right one, and she would follow the separate procedure for debugging auto mode checks.